**Credential environment variables and MCP helpers in Claude Code**

Inherited credential environment variables stopped reaching one group of MCP helpers when Claude Code 2.1.238 shipped on August 20, 2026: those defined in an agent file, a plugin or a project `.mcp.json`. A second group, made up of user, managed and claude.ai-scope helpers, got a new working location in that release, the Claude config directory. The helper in both groups is the MCP `headersHelper`.